A car-wash chain's membership chatbot runs in a tightly fenced Google Cloud environment. Its developer drafts an exception for Anthropic that works only from a few known networks and asks a teammate to check it.

The draft is too narrow. With customer-owned storage for Enterprise Frontier Safeguards (EFS, beta), Sealed Safety Data goes to a bucket in your own account, so Anthropic's accounts need a path to it. If a VPC Service Controls perimeter is in place, it needs an ingress rule that admits Anthropic's accounts to `storage.googleapis.com` from any source. The rule names the accounts and leaves the origin open.

Two other controls need a look. IP filtering must not reach Anthropic's accounts, and the same goes for an IAM deny policy. Those accounts begin with `anthropic-efs-` and end in `@anthropic-storage-us.iam.gserviceaccount.com`.